A value such as "1759178010641129" is a Unix epoch timestamp, and it is how a skill version is addressed in Claude API requests sent with the `skills-2025-10-02` beta header. Without that header, the version ID is what selects the version. Either value goes in the same place when downloading a skill version's zip archive: the `version` path parameter of the beta Download Skill Version Content endpoint, `GET /v1/skills/{skill_id}/versions/{version}/content`.